`claude-mythos-5-2` is the model name of Claude Mythos 5.2, which has the same capabilities as Claude Fable 5.2. Only organizations verified through Anthropic's verification programs can use it, and the Cyber Verification Program is one such program. Access can be requested in two ways: by applying to the verification program that covers the organization's use case, or by contacting the organization's Anthropic account team.